**If we shift half our traffic from `claude-opus-4-6` to `claude-opus-4-8`, do we gain throughput headroom?**

Not if both appear in the same rate limit group, because a model group is a set of model versions that count against one shared set of limits. In Anthropic's example response for the Rate Limits API, the `model_group` entry labeled "Claude Opus 4.x" lists all of these:

- `claude-opus-4-5`
- `claude-opus-4-5-20251101`
- `claude-opus-4-6`
- `claude-opus-4-7`
- `claude-opus-4-8`

All five strings share the entry's `requests_per_minute`, `input_tokens_per_minute` and `output_tokens_per_minute` limits, so moving calls among them stays within the same allowance. Anthropic can move a model between groups, so confirm the grouping for your organization by calling `/v1/organizations/rate_limits` with Admin API credentials and reading each entry's `models`.